Checking the links in changed files for quality and security problems is a task with its own command file in the Claude Cookbooks repository on GitHub, anthropics/claude-cookbooks. That file is named `link-review.md` and sits in the `.claude/commands/` directory, so its full path is `.claude/commands/link-review.md`. Its description reads "Review links in changed files for quality and security issues."